**Five status variants per region for Google-managed project data controls**

Not configured, pending and active are three of the five variants that a region's status can take for a Google-managed project's data controls in the Claude API beta. Status is reported separately for the two controls. For the customer-owned storage control, the type is `BetaGoogleManagedProjectStorageRegionStatus`. For the customer-managed encryption key (CMEK) control, it is `BetaGoogleManagedProjectCMEKRegionStatus`.